**1-hour cache: when to choose it**

The 1-hour cache is the option recommended for one specific problem with Claude Opus 5.6 agents on the Claude API: the prompt cache expiring while long commands or tests are running. An application whose agent waits on lengthy tool work, such as a full test suite, and finds the cache expired afterward matches this case and should use the 1-hour cache.